A cross-channel scorecard built with Automations.app's Ads Reporting & Optimization plugin draws on spend that is deduplicated and comparable, along with outcomes labeled by their source. Claude is told to use those two inputs when the scorecard is the primary task. In the plugin's Claude marketplace listing, the skill for this job appears as `ads-cross-channel-scorecard`.